`input_schema` is the part of a Claude Messages API tool definition that declares the tool's arguments. This one describes an object with a single required string, `location`:

```json
{"type": "object", "properties": {"location": {"type": "string", "description": "City name"}}, "required": ["location"]}
```

The schema lists the arguments, and the values arrive later. When a model such as `claude-opus-5-6` calls the tool, it supplies them in the `input` object of its `tool_use` block, for example `{"location": "Paris"}`.